**Letting an agent call an API without seeing the key**

Suppose a Claude Code or Agent SDK agent serves several tenants, or works on content that isn't trusted, and it needs to call an API that requires a key. Giving the agent the key puts the credential inside the agent's environment. The alternative is to keep the key outside that environment and attach it to each request after the request leaves the agent, so calls go through while the secret stays hidden. The component that does this is a proxy, run outside the agent's environment, that injects the key.